**Resolved threads in Cowork projects**

Resolved is the mark that Claude gives a Cowork project thread once the thread's work is done. The state isn't final. The user can reopen a resolved thread from its menu, and the thread opens by itself when there is something new in it. Projects have threads if the organization deploys Claude Desktop with its own model provider and has turned on the project coordinator.